**Q: I'm writing shared helpers for the Spend Limits API and the Usage and Cost Analytics API on Claude Enterprise. Do money and paging need separate handling for each?**

The two APIs follow the same conventions on both points. Monetary values are decimal strings in minor units, such as cents, so an `amount` of `"75000"` in USD is $750 and not $75,000. The rule covers caps, `period_to_date_spend` and the cost endpoint's `cost.amount`.

Lists on both APIs paginate with an opaque cursor, which your helper should pass along without interpreting it. For any job that covers the whole organization, set an explicit `limit` and go through every page, because the first page alone can miss members.